**Why do enterprise agent projects keep hitting setbacks late in the schedule?**

Anthropic's forward deployed engineering (FDE) team traces it to mismatched expectations. Stakeholder groups across an organization often differ on what the agent needs to do and on what evidence they need before it goes live. Because of that, the working team tends to face repeated setbacks as issues surface late. The team's examples are gaps in data access, an acceptance bar that keeps moving, and a first security review that happens the week before go-live. According to the FDE team, a repeatable playbook lets the working team anticipate those steps and keep momentum toward production.